**Messages written while a project was paused**

Daniel, a film editor, kept typing notes to Claude during a production break and now wonders which ones arrived.

His Cowork project was paused, which is possible when the organization deploys Claude Desktop with its own model provider and has turned on the project coordinator. When he chooses **Resume**, a message that he sent from the project's page goes to Claude. The project tells him about any other message that Claude didn't get, so that he can send it again.

An undelivered message also holds up reminders. Until Daniel sends it again, deletes it, or writes something else, reminders that Claude had already set for itself in that thread wait. A reminder that he asked for waits a day. Any of those three actions ends the wait.